**The identity provider moved its token URL. I posted only the new `token_endpoint` to Claude Tag and got a 400. What's missing?**

The secret is missing. The Claude Tag API, a beta for Claude Enterprise organizations only, answers `400` with `credential_auth_required` when an update leaves out the secret and does either of two things. One is changing a setting inside `auth`, such as `token_endpoint` or `scope`. The other is making the credential match requests it didn't match before, for example by adding or replacing a host.

Your change is the first kind. For an `oauth2_jwt_bearer` credential, resend `private_key` with it:

```json
{
  "auth": {
    "type": "oauth2_jwt_bearer",
    "token_endpoint": "https://login.example.com/oauth2/token",
    "private_key": "PEM_TEXT"
  }
}
```

The key that you send replaces the stored key.